Haiku, one of the faster Claude models, is a sensible choice for generating a prompt evaluation dataset automatically. An evaluation dataset is the set of inputs used to test a prompt. The Claude Academy course "Claude with Google Cloud's Vertex AI" gives the reason for picking a faster model for this step: what the model produces here is test data, not production output. The advice applies to automatic generation of the dataset with Claude.